**How to keep idle Claude Desktop sessions when Suspend session deletion ends**

These steps are for admins of Claude Desktop on a third-party cloud whose configuration uses Suspend session deletion, the setting named `sessionRetentionHold`. The work has to be done before 12 pm PT on December 17, 2026. An admin who misses that time loses the idle sessions the setting kept, and the deletion is permanent.

Anthropic's changelog gives two steps and says to carry them out in this order.

**Step 1: Raise all three retention periods to 3,650 days.** The three settings are:

- `chatSessionRetentionDays`
- `coworkSessionRetentionDays`
- `codeSessionRetentionDays`

Make the change in the configuration that sets these periods. Then go through your per-group policies and make it again in each policy that sets any of the three.

**Step 2: Remove `sessionRetentionHold`.** Do this only once devices have the new periods. Editing the values in step 1 is not the condition; the devices having the 3,650-day periods is.

Leaving `sessionRetentionHold` in place is not a way to keep the sessions. After the December 17 cutoff, version 4.16336.0 and later of Claude Desktop disregard the setting, and your retention periods are what apply. For that reason, the values entered in step 1 are the ones that keep the idle sessions.